You will be issuing, checking and renewing the proxy's server certificate yourself in certain Claude Enterprise MCP tunnel installs because of how the tunnel stack is deployed. In these installs, supplying only a certificate authority (CA) falls short, and a setup token is not the fitting choice either, so plan on the "your own server certificate" option from the start. The two deployment methods that impose this are `kubectl apply` and Kustomize.